Marek, a site reliability engineer, sees that a junior colleague added a secret for Claude Code sessions last week. He wonders whether she has authority over the whole organization's setup or only over her own team's Slack channel.

He can check the `via_full_manage` field in the `authorization_basis` object of the `ccr_agent_proxy_credential_created` activity, returned by the Compliance API feed at `GET /v1/compliance/activities`. That activity records the creation of a Claude Code agent proxy credential. When `via_full_manage` is true, the actor held the organization-wide Claude Tag management permission. When it is false, the actor was authorized only for the Slack channel named in `slack_channel_id`. That narrower authority comes in one of two ways: the per-channel `claude_tag_channel:manage` permission, or a direct channel-manager assignment, which shows as `via_account_assignment` being true.